A nonprofit program director has a board meeting coming up and only a paragraph of notes describing what the presentation should cover. Her colleague in fundraising has a different problem: a corporate sponsor sent its own branded slide file and expects three new slides that match it.

Claude for PowerPoint, the PowerPoint add-in available on Pro, Max, Team, and Enterprise plans, handles both jobs. For the director, it can build a deck from scratch: she opens a blank deck, describes her goal in natural language, and Claude generates a full deck structure that she can refine. For the fundraiser, it can build new slides using an existing client or corporate template. He starts with the sponsor's template already loaded and describes what he needs, and Claude generates slides using the layouts, fonts, and colors from the slide master.